**Extra turns while a Claude Code goal waits**

Up to three additional turns per goal can occur between your prompts in Claude Code, and every one of them reads the entire context. They appear when an active goal is stuck waiting on background work and Claude Code, during idle time, has Claude look in on that work. These turns are goal check-ins. To disable them, give `CLAUDE_CODE_GOAL_CHECKIN_MINUTES` a value of `0`.